# Porting notes: Claude Managed Agents webhook verification across SDK languages

A receiver for Claude Managed Agents webhooks (beta, Claude API and Claude Platform on AWS) that is rewritten in another language keeps the same registration, while a few names in the code change.

**What stays the same.** The endpoint is a record on the Claude Console's Webhooks page (`platform.claude.com/settings/webhooks?workspace=default`), tied to the one workspace chosen in the workspace picker. It needs an HTTPS URL on port 443 with a publicly resolvable hostname, and it gets only the `data.type` values it subscribes to. Its signing secret, 32 bytes with a `whsec_` prefix, was shown once at creation, so the new service needs the copy you stored securely. Supply it as `ANTHROPIC_WEBHOOK_SIGNING_KEY`. All deliveries carry three headers: `webhook-id`, `webhook-timestamp` and `webhook-signature`.

**The verification helper.** One call verifies the signature and parses the event. It reports an error when the signature is invalid or the payload is more than 5 minutes old.

| SDK | Helper |
| --- | --- |
| Go | `Unwrap()` |
| Rust | `verify()` |
| C# | No such helper |
| Every other SDK, including Python | `unwrap()` |

**The event time field.** The payload records when the event occurred as `created_at`, and some SDKs rename it.

| SDK | Field |
| --- | --- |
| Java, PHP | `createdAt` |
| C#, Go | `CreatedAt` |

Do not substitute the `webhook-timestamp` header for that field in any language. The header is set when a particular attempt is signed and is generated again for each retry, which keeps retries from failing the freshness check. A retried event would therefore show a later time than the one at which it really happened.